Priya maintains a telehealth startup's browser app, which runs custom Zoom video sessions. A tester reports that sessions misbehave, and she wants a fast checklist to run before she spends an afternoon stepping through code.

The Zoom plugin has one. It is a Claude plugin for planning, building and debugging Zoom integrations, and it lives in the partner-built folder of Anthropic's knowledge-work-plugins repository on GitHub. Inside its video-sdk skill is a document titled "Video SDK Web 5-Minute Preflight Runbook", at `skills/video-sdk/web/RUNBOOK.md`. Its opening instruction is "Use this before deep debugging." The runbook walks through the integration surface, credentials, lifecycle order, event handling, cleanup, quick probes and a decision tree, so Priya can rule out common causes first and dig deeper only if those checks pass.